**Gateway-hosted marketplaces after Claude Desktop 19.9903.0**

Version 19.9903.0 of Claude Desktop on 3P affects `url` plugin marketplaces served from your inference gateway's or bootstrap server's origin, when that origin isn't on a public host. If the entry's `installationPreference` is `"auto_install"` or `"required"` and it has no pin (`manifestSha256`), a device that updates installs every plugin in the marketplace. Installation is not limited to the plugins that `marketplace.json` marks. Setting the entry to `"available"` before devices update keeps the entry from installing the whole catalog.